Peer context is "essential, not optional" in the Valuation Context part of S&P Global's Corporate Development tear sheet, according to the tear-sheet skill in anthropics/financial-services. The skill's reasoning is that a company's valuation multiples in isolation tell a corporate development team nothing about whether the target is cheap or rich against its peer set. There is a fallback when the tools cannot supply peer multiples: the table shows the company's own multiples, and selected peer names are listed below it for the reader's reference.